Making Claude a more helpful assistant involved training on human preferences. Training of this kind can help a model act more like a chatbot, and it can improve how effectively the model follows instructions. The technique is reinforcement learning from human feedback (RLHF), and readers who want further detail can find Anthropic's paper about it at arxiv.org/abs/2204.05862.